Tracing where a Bedrock client got its region on the `anthropic` Python SDK 1.x means checking three places in order. An argument in the code is tried first, environment variables second, and the region configured for the boto3 session / `aws_profile` third. The variables are `AWS_REGION` and `AWS_DEFAULT_REGION`, and the argument that outranks everything else is `aws_region=`.

```python
client = AnthropicBedrock(aws_region=region)  # tried before variables and profile
```